A number from 0 to 6 logged after a failed Canvas API subscription can be matched to a named reason. According to the partner-built Zoom plugin's Windows Video SDK example, 0 is None, 1 is HasSubscribe1080POr720P and 2 is HasSubscribeTwo720P. Code 3 corresponds to HasSubscribeExceededLimit, 4 to HasSubscribeTwoShare, 5 to HasSubscribeVideo1080POr720PAndOneShare and 6 to TooFrequentCall. These are the subscribe fail reasons, delivered as a `ZoomVideoSDKSubscribeFailReason` to `onVideoCanvasSubscribeFail`.